Thinking cannot be switched off or given a fixed token budget on three models: Claude Opus 5.5, Claude Opus 5.6 and Claude Sonnet 5.6. Trying either returns a 400, and lowering the effort level does not make `ThinkingConfigDisabled` acceptable. Java SDK requests to these models have two valid forms with identical meaning. One omits `.thinking(...)` entirely. The other spells out adaptive thinking, in which Claude chooses dynamically when and how much to think:

```java
.thinking(ThinkingConfigAdaptive.builder().build())
```